**Changing routes or replicas without picking up a new chart**

Adding a route to an upstream MCP server, adjusting the replica count or editing a NetworkPolicy on a Helm-deployed MCP tunnel should not also bring in a surprise chart release. For Claude Platform MCP tunnels, currently in research preview, the safeguard is to pin the Anthropic chart version on every upgrade. That pin is the `--version` flag of `helm upgrade`, here set to 2.1.0 alongside the edited values file:

```bash
helm upgrade mcp-tunnel \
  oci://us-docker.pkg.dev/anthropic-public-registry/charts/mcp-tunnel \
  --version 2.1.0 \
  -n mcp-tunnel \
  -f values.yaml
```